Real-time access to London Stock Exchange Group's financial market data, covering multiple asset classes and domains, is what one listing in the Claude marketplace on claude.com says it provides. That listing is titled simply "LSEG" and carries an "Add to Claude" option. The product it describes is called the LSEG Connector.